Ben, an Owner at a small law-software firm, wants his co-founder to be able to adjust Claude in #onboarding. He searches for her in the channel's list of people to add, and her name shows **Already has full access** and can't be added.

His co-founder is also an Owner of the Claude organization. Claude Tag's channel manager role, available on the Enterprise plan, exists so that members can set up Claude in specific Slack channels without the Owner role. Owners can already configure every channel, so the **Add managers** list marks them **Already has full access** and doesn't let them be added.

Ben has nothing to grant. His co-founder can open the channel's Configure page from the **Configure** link in a Claude reply, or go to `claude.ai/admin-settings/claude-tag`.